**Threads that nobody asked for explicitly**

Code that creates the SDK's beta tool runner for Claude gets a message thread without requesting one. Message threads are a beta feature that keeps the conversation on the server for a short time so that later turns send only new messages. The thread that a runner creates for itself starts with the `continue_unthreaded` setting, which stops using `thread` after an unsupported request or a repeated `thread_not_found` following a replay. Opting out happens at creation, and in Python the call is `tool_runner(..., thread=False)`.